A woodworker named Tobias already has a shop full of cutting boards and serving trays on Etsy. He wants to test two decisions, offering free shipping and staying in Etsy's Offsite Ads, and he would rather test them against what he actually charges than against invented figures.

The Product Pricing for Etsy plugin in the Claude marketplace covers both needs. Its listing says: "Check free shipping and Offsite Ads, or connect your shop and use the prices of your own listings." Tobias can therefore check each of the two options with the plugin, and he can connect his Etsy shop so that the prices come from his real listings. Among the plugin's skills, `free-shipping-price` handles the shipping question and `offsite-ads-check` handles the Offsite Ads fee.